**Q: Personal plugins in Claude Enterprise are totally read-only to the Plugins API, right?**

Almost. For a member-owned plugin (`owner.type` is `user`), you can read its details and download its files. One write is also possible: you can delete the plugin, but only when its marketplace has the source `manual`, meaning plugins are uploaded rather than synchronized from Git.

Other changes stay with the member. Uploading a version returns `403`, and so does choosing the served version, which is the version people actually receive. The owning member picks the served version in claude.ai. The plugin's shares, which say who can use it, work the same way: `GET /v1/organizations/plugins/{plugin_id}/shares` lets you read them, while only that member manages them, in claude.ai.